In a usage-based Claude Enterprise organization that leaves the default in place, members can see the hourly view and breakdowns of their own usage in Settings > Usage. This has been the default state since July 11, 2026. Hiding the breakdowns takes a deliberate step: someone with the right role must switch off the organization-wide toggle called Member analytics.